"What should my prompt look like before I start testing it?" asks Dana, who runs support operations at a small retailer and is drafting a bot that answers from company policy. She would like a working pattern to copy.

The Claude Cookbook recipe "Generate synthetic test data for your prompt template", a Python notebook built on the Claude API, ships with one. Its example is a customer support bot for Acme Corporation. The FAQ sits inside `<documents>` tags, the customer's message sits inside `<question>` tags, and each is a variable marked with double curly brackets:

```python
prompt_template = """You are a customer support bot for Acme Corporation.
Here is an FAQ with Acme's relevant policies:
<documents>
{{DOCUMENTS}}
</documents>
Please respond to this customer support question using details from the policies:
<question>
{{QUESTION}}
</question>"""
```

The example is meant to be replaced, so Dana swaps in her own wording and keeps the double brackets around each variable.